A drone-surveying company keeps one snippet that it pastes at the top of every Terraform project that touches Claude. It contains an organization ID and a named login profile. In a new project on Google Cloud, the snippet is rejected.

The Anthropic Terraform provider (beta) refuses both `organization_id` and `profile` when `platform = "google_cloud"`, the setting for Claude Models on Google Cloud (Anthropic managed). It refuses them in the same way when `platform = "aws"`, the setting for Claude Platform on AWS. On these two platforms the provider uses the cloud's credentials in place of Claude API credentials.

The fix is to delete both arguments and set `platform`, `google_cloud_project` and `workspace_id`. The team should also check its resource list against the Terraform provider docs, because fewer resources are available on both platforms than on the Claude API.